Teachers at a language school use an in-house assistant built on Claude. Several have asked for a way to turn a reading passage into a vocabulary quiz, but only when they want one. They don't want quizzes appearing because the model or the app decided it was time.

A workflow that people trigger on demand is the ideal case for prompts in the Model Context Protocol (MCP). A prompt is a predefined workflow on an MCP server, and user actions are what set it off.

The school's developer should implement the quiz routine as an MCP prompt and surface it through a button, a menu item or a slash command. Tools would hand the decision to Claude, and resources would hand it to the application code. A prompt leaves it with the teacher.